Two developers on a customer-support bot have recorded twenty Claude API conversations to see why Claude Mythos 5.1 drops reasoning. One suggests adding them to the repository as test fixtures and turning the best ones into an eval set.

Those recordings are preserved-thinking captures: exact request bodies used to find history edits that invalidate `thinking` blocks on Claude Mythos 5.1. They hold conversations as end users had them and cannot be redacted, because the check compares the bytes. Their handling follows from that:

- Keep captures outside the repository, or ignored by version control.
- Never commit them, or any eval set derived from them.
- Run the analysis scripts, `prefix_diff.py` and `drop_block_probe.py`, on a machine that may hold that data.
- Delete the captures when done.

The pair moves the files out of the repository and drops the fixture idea.